Some teams want a reader to click a line in a document and land in a Claude Code session, while others want a script or shell alias to start that session without a click. One mechanism serves both needs: the `claude-cli://` deep link. Written as a Markdown link, it fits a runbook or similar document on a platform that allows custom URL schemes. Passed to a URL-opening command, it fits shell scripts, aliases and automation. Either way the prompt is filled in and waits for Enter before it is sent.